A tool use request from Claude, in an application built on the Model Context Protocol (MCP), is not executed by the application server itself. Running tools is the job of the MCP server. The application server recognizes that Claude wants a tool run and asks the MCP client, its bridge to the MCP server, to run that tool with the arguments Claude specified.